**Three months of data preparation for donor reports in minutes**

About three months of data preparation went into a tool that lets university deans get donor reports within minutes, narrowed by where donors are located and by their giving history. That work was done at Syracuse University, a private research university in New York that has deployed Claude across its campus. When Anthropic published its customer case study on Syracuse, the donor project had not yet launched and was described as coming soon.